Forking and adapting working code is one way to get an in-app assistant for shoppers plus a second assistant for platform sellers or internal operations staff. Such code exists for Claude Managed Agents, for the Claude Agent SDK, and for the Messages API, with each of the two agents implemented on all three. Nothing in it is hosted for you, and it is not a supported product. This open-source reference implementation is named Claude for commerce, and its two parts are called the shopping agent and the merchant agent.